Helen runs a regional office as an organization owner in Claude for Government. She would like to control seat tiers for her own staff and sees a matching setting on her Config page, but she can't change it.

The page is behaving as intended. Almost all Config settings can be set at either the tenant or the organization level, but some can be set only by a tenant administrator. **Let organizations manage their own seat tiers** and **Compliance API** appear on both pages and are always read-only at the organization level.

Helen's route is to ask a tenant administrator to change **Let organizations manage their own seat tiers** under **Settings > Config** at the tenant level. No lock has to be lifted, since tenant-only settings don't need a lock. They also can't be set for a directory group.